While filling in a data inventory for an e-learning platform, a developer gives all Anthropic access records a single lifespan and starts sketching a cleanup script to purge old ones through the API. Both assumptions need correcting.

Access Transparency events live in two places with different rules. On the Compliance API Activity Feed they follow the feed's retention, under which activities are retained for 6 years. The transparency log, a beta append-only signed record of those events, has no expiry at all. The inventory should carry a separate line for each.

The cleanup script has nothing to call on the log. Every transparency log endpoint under `https://api.anthropic.com/v1/compliance/transparency_log/` is read-only, so a customer has no way to delete an entry or amend one.